**Reading the result of a Claude Tag reinstall**

Two outcomes tell an admin where a Slack workspace stands once the Claude app has been reinstalled. A reaction followed by a normal reply shows that Claude Tag is working again. A reply stating that the workspace isn't set up shows that more work remains: the link between the workspace and the Claude organization, called the pairing, has to be redone. No special channel is needed to see either outcome, because the check is simply to mention `@Claude` anywhere in the workspace.